**I'm hoping to use the ClickHouse connector to have Claude fix some bad rows in my tables. It can run updates too, right?**

No, the SQL queries that the ClickHouse connector for Claude runs are read-only. Its query tool is `run_select_query`, and the Claude marketplace listing describes the purpose as running read-only SQL against your ClickHouse Cloud data to get instant analytical answers. You could ask Claude in conversation to find or count the bad rows, since that only reads data, but a read-only query does not change them. The correction itself would have to happen somewhere other than this connector's query tool.